# Worked example: a capped code review session on a GitHub repository

A developer already has a reviewing agent (`agent_abc123`) and an environment (`env_abc123`) in Claude Managed Agents, which is in beta under the header `managed-agents-2026-04-01`. She wants one CreateSession call that mounts a repository, hands over the task and limits spending to $25.

```json
{
  "agent": "agent_abc123",
  "environment_id": "env_abc123",
  "title": "Auth module review",
  "resources": [
    {
      "type": "github_repository",
      "url": "https://github.com/owner/repo",
      "authorization_token": "ghp_...",
      "checkout": { "type": "branch", "name": "main" }
    }
  ],
  "initial_events": [
    { "type": "user.message", "content": [{ "type": "text", "text": "Review the auth module." }] }
  ],
  "budget": {
    "type": "limit",
    "max_list_cost": { "amount": "2500", "currency": "USD" }
  }
}
```

The first two fields are the only required ones. She passes `agent` as a string, so the session uses the agent's latest version. An object of the form `{type: "agent", id, version}` would have selected a specific version.

Inside the `github_repository` resource, `url` and `authorization_token` are both required, and `checkout` selects the `main` branch. She omits `mount_path`, whose default is `/workspace/<repo-name>`, so this repository appears at `/workspace/repo`.

The `initial_events` array seeds the session with her user message at creation, which starts the agent loop in the same call.

The `budget` is a hard cap on the session's list-priced spend. Its `amount` is a string counted in cents, so `"2500"` means $25.00. Writing `"25"` would have capped the session at 25 cents.